**Where to read what changed, by the kind of Claude Tag object**

The event to open in the Activity Feed depends on what was edited. Settings on a Slack channel or workspace lead to `ccr_agent_updated`, a Bundle's instructions, repositories, or plugins lead to `ccr_agent_proxy_profile_updated`, and a credential's name, hosts, or `auth` lead to `ccr_agent_proxy_credential_updated`. Each one names the changes in `updated_fields`. Expect nothing in the credential event's list if your organization has a customer-managed encryption key or couldn't be checked for one. Claude Tag's API, a beta, serves Claude Enterprise organizations only.